A paid search specialist at an agency spends hours going through the search terms in a client's ad account to decide which ones to mark as negatives. She would welcome help with the digging, but she does not want any tool editing the account before she has seen its suggestions and why it made them.

Anthropic's on-demand webinar "How Anthropic's marketing team uses Claude Cowork" demos a Google Ads search term audit that works this way. In Claude Cowork, the workflow mines the Google Ads account and flags negatives, giving reasoning for them. It then waits for the user's approval before changing anything. Austin Lau from Anthropic's growth team presents it as one of the workflows he runs every week.